**I'm writing my first request hook for the self-hosted Agent Proxy. Does the URL come in as a command-line argument, and which environment variables can I rely on?**

There are no arguments. The self-hosted Agent Proxy runs the hook, the executable named `request`, as the proxy's account, with no shell and with `/` as the working directory. The request arrives on standard input as HTTP/1.1, so read the URL from the request line there.

The hook's environment holds three variables:

- `PATH=/usr/local/bin:/usr/bin:/bin`
- `CLAUDE_AGENT_PROXY_REQUEST_ID`
- `CLAUDE_AGENT_PROXY_BODY_TRUNCATED`, set to `1` or `0`

The session's credential isn't passed to the hook.